**Logging what Claude searched for**

To record the searches that Claude 4.5 and later models make against a tool catalog, read the search text and any result cap from the Claude API response. A regex search stores its text under `pattern`, and a BM25 search stores it under `query`. A cap, when present, is the integer `limit`, which ranges from 1 to 10,000; without it, at most 5 tools return. A regex search capped at ten looks like this:

```json
{ "pattern": "weather", "limit": 10 }
```

This object is the `input` of the tool search tool's `server_tool_use` block.